**Header for the new Claude usage and cost beta?**

Use `analytics-usage-cost-2026-08-24`. Requests to Anthropic's Usage and Cost Analytics API, which is in beta, need that header. Copy the value exactly as written:

```
analytics-usage-cost-2026-08-24
```

The date inside the header, 2026-08-24, differs from the date Anthropic announced the beta in the Claude changelog, which was October 29, 2026, so do not swap in the announcement date. The API reports token usage and cost for both Claude Console and Claude Enterprise organizations through the same endpoints, and requests from either kind of organization need this header.